`runner_pool_id` is an optional field on three Compliance API activity types from `GET /v1/compliance/activities`: `ccr_session_created`, `ccr_session_updated` and `ccr_session_deleted`. It gives the self-hosted runner pool that the Claude Code session was on at the time of the event, for example "ccpool_01HX...". The value is null in three cases: the session was not on a self-hosted runner pool, its pool is not known, or the event was recorded before the field was introduced.